**One key for admin endpoints and several workspaces**

A developer may want a single Claude API credential that can call admin endpoints and also make requests in more than one workspace. Its reach across workspaces follows the account behind it: the account must be a member of a given workspace and be able to use the API there. The credential that fits is a personal key or a service account key scoped to the organization. When only one workspace is involved, either key type can be scoped to that single workspace instead.